Fifteen thousand Heavy requests a day on a Pro account, or 30,000 on Business+, is a daily allowance that Resource-Intensive APIs draw on as well. Per second, Heavy calls are held to 5 (Pro) or 10 (Business+), Medium calls to 10 or 20, and Light calls to 20 or 40. The Zoom Plugin's rate-limits reference, in Anthropic's knowledge-work-plugins repository, gives these numbers for the Zoom Contact Center API.